**Parallelization and specialization compared**

Anthropic's January 23, 2026 article "Building multi-agent systems: When and how to use them" describes parallelization and specialization as two of the situations in which several agents outperform one. They address different problems and carry different risks.

| | Parallelization | Specialization |
|---|---|---|
| Arrangement | Several agents work on independent pieces at once | Each agent gets tools, a prompt or expertise matched to its role |
| Main gain | Thoroughness | Can improve reliability over one agent with dozens of tools |
| Good fit | Tasks that decompose naturally, such as research across multiple sources or tests for multiple components | Clearly separable domains with unambiguous routing decisions |
| Main drawback | More tokens and often longer total execution time | Routing complexity and more prompt maintenance |

On parallelization, the article makes two claims about time that hold together. Parallel subagents can deliver substantial speedups on independent pieces, and concurrency beats running that same work in sequence. Compared with a single-agent system, however, a multi-agent system often takes longer overall because it performs far more computation. Anthropic therefore calls thoroughness, not speed, the primary benefit: parallel agents cover more ground in a large information space or a many-sided question than one agent can within its context limits.

Specialization comes in three forms: tool set, system prompt and domain expertise. It depends on an orchestrator, the agent that classifies each request and delegates it, and a misrouted request produces poor results.

Token overhead applies to multi-agent designs generally. Anthropic puts it at typically 3 to 10 times the tokens of a single-agent approach for equivalent tasks, caused by separate context for each agent, messages exchanged for coordination, and summaries written when results pass between agents.